Thirteen contract topics make up the checklist that Claude is told to apply to any vendor's AI agreement. They can be read in groups: data handling (training on customer data, confidentiality of inputs, data residency, term and termination), outputs (ownership/IP, liability, human review rights), operation (model changes, incident notification, use restrictions, audit/auditability) and the supply chain (subprocessors/model providers, stacked-vendor accountability). The checklist belongs to vendor-ai-review, a skill in the ai-governance-legal plugin of Anthropic's claude-for-legal repository on GitHub.